A work order covering the component, the failure mode, the urgency, the parts and the intervention window is what a maintenance team receives when one of five agents monitoring live factory signals spots a failure or forecasts an imminent one. Getting to that stage takes a manufacturer's PDF, answers to four plain-language calibration questions, and no more than 15 minutes of plant profiling. Idriss Benguezzou and Adam Hnaien built this system for the Built with Opus 4.7 Claude Code hackathon and called it ARIA, for Adaptive Runtime Intelligence.